How many markers does a list of tools need? The author of a sailing-trip planner, whose assistant checks the weather and the local time, was about to tag each tool separately so that the Claude API would stop reprocessing them on every turn.

One is enough. With prompt caching, `cache_control: {"type": "ephemeral"}` on the last entry of the `tools` array caches the whole tool-definitions prefix, from the first tool through the marked one:

```json
{
  "tools": [
    {
      "name": "get_weather",
      "description": "Get the current weather in a given location",
      "input_schema": {
        "type": "object",
        "properties": {
          "location": { "type": "string" }
        },
        "required": ["location"]
      }
    },
    {
      "name": "get_time",
      "description": "Get the current time in a given time zone",
      "input_schema": {
        "type": "object",
        "properties": {
          "timezone": { "type": "string" }
        },
        "required": ["timezone"]
      },
      "cache_control": { "type": "ephemeral" }
    }
  ]
}
```

Only `get_time` carries the marker, yet `get_weather` is cached too because it sits ahead of that breakpoint.